The Claude Science desktop app on a Mac opened either in a browser tab or in its own window. An update that a member installed from inside the app could switch it to its own window, but only if that member's account owned the installed app and could replace it. A copy that device management installed as root therefore never switched. After the owning account made the switch, every account opening that copy got Claude Science in its own window. The desktop app has since closed.